A reader checking a figure in an advisor's meeting prep doc needs to know which system to look in and where. For that reason every citation retains its id and page number and identifies its originating system, with Claude supplying the system's name if the returned form left it out. The form otherwise stays as it was returned, and the document's name is the only element that can be abbreviated. The rule comes from the pre-meeting skill in the Claude for Financial Advisors plugin from Anthropic.